A teacher who asks for a differentiated English language arts lesson without specifying tier scope should get a single combined question first: "I'll differentiate this into below / at / above grade-level tiers — are those the right three? And any specific learner needs I should know about (ELL levels, IEP goals)? If not, I'll apply UDL defaults (sentence supports and vocabulary support across all tiers)." ELL means English language learner, IEP individualized education program, and UDL Universal Design for Learning. If scope was given, defaults are applied silently and generation proceeds. This instruction to Claude is rule R8 in the ELA reference of Anthropic's `k12-lesson-differentiation` skill.